**What else can a prompt hook return besides a block?**

*I keep renaming my Claude Code sessions by hand, and I'd love a hook to do it from my first message. While I'm at it, can I stop the block message from repeating the prompt?*

A `UserPromptSubmit` hook's JSON output handles both, using fields inside `hookSpecificOutput`:

* `sessionTitle` sets the session title, so you can name sessions automatically from the prompt content.
* `additionalContext` is a string added to Claude's context alongside the submitted prompt.
* `suppressOriginalPrompt`, when `true` and the hook blocks the prompt, leaves the prompt text out of the block message.

The last field only changes the message. The prompt can still appear in local files such as the session transcript and your prompt history.